Five valid reads of Security posture results through the Compliance API produce five activity records, one for each request. The rule covers calls to `GET /v1/compliance/organizations/{organization_id}/security_posture` made with a parent organization's key, and also calls made with a key for a single organization on Claude Enterprise. To count, a call must clear the checks on its key, scope, and version, and it must have no query parameter in its URL. The activity written for each such call is named `compliance_api_accessed`.